Omar is building an inventory of his university lab's cloud setup and wants to know which details he can pull about the bucket that receives inference data from Anthropic.

The Anthropic Terraform provider (public beta) exposes them through the `anthropic_beta_external_storage` data source, which takes an `external_storage_id` and describes External Storage, a bucket in the organization's own cloud account. Its read-only attributes are `created_at`, `display_name`, `id`, `provider_config`, `setup_template_version`, `status`, `updated_at` and `user_profile_id`.

Some of them can be empty, which matters for Omar's inventory. `display_name`, the human-friendly name, is null if none was set. `user_profile_id` is the user profile the storage is bound to, or null. `setup_template_version` is null if no version was recorded. The attributes `provider_config` and `status` have nested schemas of their own.